Which Claude models can return their reasoning as part of a response? Among the 4.x models, the answer is `claude-opus-4-5-20251101`, `claude-haiku-4-5-20251001`, `claude-opus-4-6`, `claude-sonnet-4-6`, `claude-opus-4-7` and `claude-opus-4-8`. The version 5 IDs are `claude-opus-5`, `claude-sonnet-5`, `claude-fable-5` and `claude-mythos-5`, followed by `claude-fable-5-1`, `claude-mythos-5-1`, `claude-fable-5-2`, `claude-mythos-5-2`, `claude-opus-5-5`, `claude-sonnet-5-5`, `claude-haiku-5-5`, `claude-opus-5-6` and `claude-sonnet-5-6`. `claude-mythos-preview` is supported as well. On all of them, the Claude API feature that delivers the reasoning is the thinking block.